**Q: We've coded the moves for walking Claude model tiers and effort levels toward lower cost. Are the moves all we need, or is something missing?**

Moves alone aren't enough. The eval-driven model × effort cost walk relies on four rules for deciding what each result means:

1. Register the quality floor before round 1, with its rationale.
2. Run a cell (one tier at one effort level) at least twice, n >= 2, before promoting it to incumbent if its margin over the floor is inside the noise bar, meaning the eval's run-to-run variation.
3. Re-test any fail inside the noise bar of the floor before stepping to higher effort because of it.
4. Treat pruning as calibrated deferral: a cell set aside on projected cost can be re-admitted when the projections recalibrate.